**Our IAM Identity Center lives in one AWS region and we run Amazon Bedrock in a different one. I assumed Claude Code needs those to be the same. Do I have to change my SSO profile?**

No, the two regions can differ. When Claude Code uses an AWS SSO profile, it reads the profile's `sso_region` value and asks the IAM Identity Center in that region for role credentials. Nothing requires `sso_region` to equal the region where you run Amazon Bedrock. Leave the profile pointing at your IAM Identity Center region, sign in with `aws sso login --profile=your-profile-name`, and set `AWS_PROFILE` to that profile's name.